A state's default rule on written consents may not be the rule that binds a given company. Its charter or bylaws might demand more signatures, set another window for notice, or bar certain actions from being approved by consent. Checking for an override of this kind is one of the questions that Claude is asked to research before drafting a board or committee consent, according to Step 4 of the corporate-legal `/written-consent` skill in Anthropic's claude-for-legal repository.